# How Claude apps gateway runs on AWS

Claude apps gateway is a private HTTPS endpoint that an organization runs on its own network. Developers sign in to it through the organization's identity provider (IdP). Anthropic's AWS example deployment puts Amazon Bedrock behind the gateway as the model upstream, meaning the service that receives the forwarded model requests. The example shows how the pieces fit on customer-managed infrastructure. It isn't a supported production deployment, and you are expected to adapt it to your environment.

A request starts in a developer's Claude Code session and travels over HTTPS to an internal Application Load Balancer. Behind the load balancer sits the gateway container, in private subnets. Compute comes in two forms: an Amazon ECS service on AWS Fargate, or an Amazon EKS Deployment. Either way, the container image is pulled from an Amazon ECR repository at deploy.

Session state lives in the gateway's store, an Amazon RDS for PostgreSQL instance. The database is also placed in private subnets and is not publicly accessible.

When the gateway forwards a model request to Bedrock, it authenticates with its own IAM role. That role carries three actions:

- `bedrock:InvokeModel`
- `bedrock:InvokeModelWithResponseStream`
- `bedrock:CountTokens`

On ECS the role is attached as the task role. On EKS it is bound through IAM Roles for Service Accounts (IRSA). Because Claude Code sessions reach Claude models through this role, no model credentials land on developer machines.